# Porting notes: a workflow run client from Python to Go, Java or PHP

These notes cover field names that change when a Claude Managed Agents client (beta) moves between SDKs. The client follows workflow runs, which are executions of agent-written programs whose agents work in session threads.

| Python | Go | Java | PHP |
| --- | --- | --- | --- |
| `session_thread_id` | `SessionThreadID` | `sessionThreadId` | `sessionThreadID` |
| `tool_use_id` | `ToolUseID` | `toolUseId` | `toolUseID` |
| `custom_tool_use_id` | `CustomToolUseID` | `customToolUseId` | `customToolUseID` |
| `is_error` | `IsError` | `isError` | `isError` |
| `next_page` | `NextPage` | `nextPage` | `nextPage` |

**Catching up.** A reopened stream carries only events emitted from that moment on, so the reconnect path must list past events with a `types` filter (`Types` in Go and C#), one entry per event type.

**Ending the page loop.** Each response's `next_page` goes into the next request as `page` (`Page` in Go and C#). The loop ends when the value is missing or empty, and "empty" differs: `None` in Python and Rust, `""` in Go, `Optional.empty()` in Java, `nil` in Ruby, `null` otherwise. Ruby names the field `next_page_`, and C# uses `NextPage`.

**Answering tools.** Calls and confirmations from run threads arrive on the primary stream, and the thread ID field tells you where each came from. Copy the event's `id` (`ID` in Go and C#) into the tool use ID or custom tool use ID field. Resist batching results during the port: if the server refuses one event, it refuses the entire request, so each tool result travels alone.

**Cancelling after an interrupt.** Calls may still be waiting on the client, and every one needs an answer. Deny those that ask for confirmation. For an allowed custom tool call, return a result with the error flag set to `true` and the reason as text in `content` (`Content` in Go and C#).